# Questions and answers: invoking and configuring handbook-updates

**What does the skill do?**
The handbook-updates skill diffs a proposed change to an employee handbook against the current version. It flags ripple effects elsewhere in the handbook and impacts on state supplements.

**Where is it published?**
It is part of Anthropic's employment-legal (Employment Counsel) plugin in the GitHub repository anthropics/claude-for-legal.

**When is it meant to be used?**
Its description names three phrases: "update the handbook", "add this to the handbook" and "handbook change". It also applies when a user has a policy that is ready for insertion.

**How does it know where the handbook is?**
The skill loads its context from the plugin's configuration file:

```
~/.claude/plugins/config/claude-for-legal/employment-legal/CLAUDE.md
```

Three items come from there: the handbook location, the list of state supplements and the update cadence.

**Does an in-house team have to pick a matter first?**
Not by default. The skill looks at `## Matter workspaces` in the practice-level CLAUDE.md, and for in-house users `Enabled` defaults to `✗`. In that state the skill relies on practice-level context and the user sees nothing of the matter machinery.

**What happens if matter workspaces are switched on but no matter is active?**
The skill tells Claude to ask which matter the work is for. The user can answer by running `/employment-legal:matter-workspace switch <slug>` or by saying `practice-level`.